Tomasz, a contractor two days into a Linux recording bot, has reached a class whose methods he needs to look up, and he would like to see a full sample project next to his own code.

The `video-sdk/linux` skill in the Zoom plugin, from the `partner-built` folder of Anthropic's knowledge-work-plugins repository, names three places to go for the Zoom Video SDK on Linux:

- Official documentation: https://developers.zoom.us/docs/video-sdk/linux/
- API reference: https://marketplacefront.zoom.us/sdk/custom/linux/
- Sample repository: https://github.com/zoom/videosdk-linux-raw-recording-sample

For his method lookup, the API reference is the right address, and it sits on `marketplacefront.zoom.us`, a different host from the official documentation on `developers.zoom.us`. For sample code he can open the repository under the `zoom` account on GitHub, whose name marks it as a raw recording sample for Linux.